A conference organizer wants to invite senior engineering people at larger American firms. He can describe the audience in a sentence, but he wonders how a sentence becomes filters that Apollo.io can search on.

The `sequence-load` skill of the Apollo plugin for Claude Code and Cowork does this in its first step, when it parses the input. It maps each kind of targeting criterion to an Apollo search parameter:

- Job titles → `person_titles`
- Seniority levels → `person_seniorities`
- Industry keywords → `q_organization_keyword_tags`
- Company size → `organization_num_employees_ranges`
- Locations → `person_locations` or `organization_locations`

One of the skill's sample commands is close to his need:

```
/apollo:sequence-load directors of engineering, 500+ employees, US → Demo Follow-up
```

It contains a job title, a company size and a location, each of which has a parameter in the list. The skill later passes these criteria to Apollo's people search.